A backend developer inherits a webhook service and has no idea which security holes it contains or how to close them. Claude Security is Anthropic's product for finding and fixing vulnerabilities. Anthropic says it "reasons about your code like a security researcher" in three activities: scanning for vulnerabilities, validating findings and proposing targeted patches.

Anthropic's cybersecurity page illustrates this with a sample scan of 247 files in `acme-corp/hookrelay`, filtered to severity high and above. It reports 4 findings and filters out 12 lower-severity ones. One of the critical findings reads:

```
Shell command injection via webhook payload
app/services/notifiers/script_runner.py:21 · Command injection
```

Each finding in the illustration carries a severity, a description, a file and line, and a category.